Liam owns his company's Claude Team plan and can open the team's private plugin repository on GitHub without trouble. Yet when he tries to connect it as an organization plugin marketplace, the repository doesn't show up.

Personal access alone isn't sufficient, because Claude uses two credentials. His personal GitHub token is checked first, to confirm that he has access to the repository. The sync that pulls the plugins in runs on a different credential, the installation token of the Claude GitHub App.

The fix is to make sure the Claude GitHub App is installed in that specific repository. With the app installed there, Liam returns to Organization settings > Plugins & skills and connects the repository as a marketplace.